# Questions and Answers: Usage Tiers on the Claude API

**What decides how fast my organization can use the Claude API?**
Your usage tier does. A usage tier is the level your organization currently holds, and the rate limit applied to your Claude API requests follows from it.

**Does a tier control only rate limits?**
No. Each tier has different spend limits as well as different rate limits. A change of tier affects both how much the organization can spend and how much traffic it can send per minute.

**How does an organization move to a higher tier?**
Advancement is automatic and is based on usage thresholds. As an organization's usage of the Claude API meets those thresholds, it is moved up.

**Will automatic advancement continue indefinitely?**
It will not. The automatic process applies up to Tier 4. An organization already on Tier 4 should not expect usage thresholds to move it further automatically.

**Where can I see which tier we are on?**
Open the Claude Console. It displays the organization's current tier together with its current limits.

**A colleague at another company told me their limits. Can I plan around those numbers?**
That is unreliable, because their organization may sit on a different tier from yours, and different tiers have different spend and rate limits. The values shown for your own organization in the Claude Console are the ones to plan with.

**We wrote down our limits some time ago. Are they still right?**
They may be out of date. If the organization was below Tier 4 and has since crossed a usage threshold, it may have advanced automatically, bringing a different set of spend and rate limits. Checking the Claude Console again before a launch or a large job confirms the present tier.